**People on my team say their Claude Code cloud sessions sometimes sit around before anything happens. We run a self-hosted environment with the orchestrator. What do I alert on for p99 wait time?**

Use the histogram `claude_code_self_hosted_orchestrator_session_queue_wait_seconds`, which is meant for p50/p99 queue-time alerting. It records the seconds each session waited in the queue before the orchestrator (the optional process that starts runners as sessions queue) claimed it for spawn, based on the queue-wait timestamp that the control plane sends with each spawn request. Pre-warming spawns aren't sampled.

To split waits by spawn reason, such as `resumed`, use `claude_code_self_hosted_orchestrator_session_queue_wait_by_reason_seconds{reason}`, which requires Claude Code v2.1.328 or later. Self-hosted environments are in public beta on Team and Enterprise plans.